# Worked example: will Claude Code open this elicitation URL?

A developer's Model Context Protocol (MCP) server needs a user to sign in partway through a task. The server uses elicitation, the mechanism for requesting structured input mid-task. Claude Code shows the dialog in the terminal with no configuration by the user and relays the answer to the server.

Two modes exist. Form mode presents server-defined fields, such as a project name and a due date. URL mode asks whether to open a link in the browser. Sign-in finishes outside the terminal, so the developer picks URL mode.

## The length rule

Claude Code hands the URL to the system's URL handler as a command-line argument and caps the argument's length. The cap is measured after escaping for the command line. A character that needs escaping, such as `%` or `&`, counts four times: once for itself and three more for escape characters. A URL with no such characters reaches the cap at about 8,000 characters.

## Three candidate URLs

| URL length | Characters needing escapes | Counted length | Outcome |
|---|---|---|---|
| 6,000 | 0 | 6,000 | Under the cap |
| 6,000 | 900 | 5,100 + 900 × 4 = 8,700 | Over the cap |
| 4,500 | 1,500 (every third is `%`) | 3,000 + 1,500 × 4 = 9,000 | Over the cap |

In the last row, each group of three characters counts as six, which doubles the length. That is why a URL built largely of percent-escapes reaches the cap at roughly 4,000 characters.

For the two URLs over the cap, the user can only decline the request. The developer therefore checks the escaped length of the sign-in link and keeps it under the cap.